Onboarding a new franchise at a chain of climbing gyms means a fresh Claude workspace and a few staff added to it. The developer automating this has two keys on hand and isn't sure either covers both steps.

On the Claude API, the Anthropic Terraform provider handles workspaces, workspace members, external keys, OpenTelemetry destinations and organization user data sources as organization resources. It accepts a federation profile whose rule has `org:admin`, a login with `--scope org:admin`, or an Admin API key. A workspace-scoped Developer API key doesn't work for any of them.

The Admin API key comes with a limit. For changes to workspace members, external keys or OpenTelemetry destinations, an `org:admin` token is the credential to use. Since his configuration has both `anthropic_workspace` and `anthropic_workspace_member`, he picks the `org:admin` federation rule or login, which covers both steps.